# Worked example: reading one morning's floor schematic

Suppose a supervisor opens a report from the daily-production-report skill in Anthropic's Claude for Manufacturing plugin. The floor view shows the plant's machines on a schematic, coloured by OEE (overall equipment effectiveness). Under the default thresholds, 75% or above is good and below 60% is poor. Five things stand out.

**A machine above 75% is marked poor.** It stopped at 02:20 and has not restarted. A machine that is currently down always counts as poor, whatever its OEE for the day, and it reads *"down since 02:20"*, never a zero duration. The rule keeps a stopped machine from showing green because the day's average was fine.

**A machine is grey.** The export had no row for it, so it reads *no data*. Drawn red at 0%, it would look to the meeting like a breakdown.

**Two lists sit under the schematic.** *On the plan, not in the data* holds a drawn machine that matches no asset. *Not on the floor plan* holds an asset in the data that has no machine on the drawing. Neither kind is dropped.

**One listed asset carries a note.** It appeared after the layout was approved, so it is marked *"new since the layout was confirmed"* and is not placed on the schematic. This stops a stale layout from silently hiding a recent addition.

**Clicking a machine opens nothing.** The view offers no click-through detail and no per-machine trend. For a machine's availability, performance and quality, the supervisor reads the OEE table below, which carries all three components for every machine.

The view has no live status either. Its own line gives the export timestamp and says "Not live", which guards against a day-old schematic being taken as current.